`JSONArray` and `JSONObject` are two common types in the Model Context Protocol (MCP) 2026-07-28 schema. `JSONArray` is an array whose items are each a `JSONValue`. `JSONObject` is a map from string keys to `JSONValue` values. A `JSONValue` is a string, number, boolean, null, `JSONObject`, or `JSONArray`, so the two container types can nest inside each other.

```typescript
type JSONArray = JSONValue[];
type JSONObject = { [key: string]: JSONValue };
```